**Q: I'm still fiddling with my first skill, trying it out and rewording things as I go. Where's the best place to do that?**

Use Claude.ai or Claude Code. Anthropic's "The Complete Guide to Building Skills for Claude" compares those two products with the API and names Claude.ai or Claude Code as the best surface for three use cases:

- End users interacting with skills directly
- Manual testing and iteration during development
- Individual, ad-hoc workflows

Trying a skill by hand and rewording it falls under the second item. The guide points to the API for a different group of cases, such as applications that use skills programmatically.